A reviewer checking the method behind the Claude Cookbooks latency results asks how run order and caching were controlled, and whether any attempts were dropped.

In each round of their sweep over the `desk_agent` tasks, the cookbook's authors ran every task once per setting in a shuffled order. They left some attempts out, such as those whose first call found the cache cold, and `results/README.md` lists and counts them.

To stop batches from sharing a cache, they began each batch's system prompt with a one-line session label that was new in every round. That label also set the batch's shuffled order. A reviewer who reproduces runs with the notebook's `run_task()` function should know that it doesn't add the label, so it differs from the sweep on this point.